An error about data retention came back on the first try, and a developer at a theme park operator is already drafting a message saying that Anthropic never granted what the company applied for. His shift-scheduling assistant for park staff runs in a workspace under Legacy zero data retention (Legacy ZDR), and he had picked a model from memory.

That error alone doesn't settle anything. The data retention exemption from the Enterprise Frontier Safeguards application (EFS is in beta) allows supported Covered Models, meaning models that require data retention, under Legacy ZDR. A request fails with a data retention error when the exemption is missing, and it fails identically when the model is one that the exemption doesn't support.

For a valid check, he confirms that the model is a supported Covered Model and that the Legacy ZDR workspace belongs to an internal use organization. With the exemption, that request succeeds.